**Run threads can't launch runs**

A run thread is a session thread that the Claude Managed Agents server (beta) creates for an agent working inside a workflow run, the execution of a program that coordinates many agents. The agent in such a thread has no ability to start a run of its own. Starting runs belongs solely to the agent on the session's primary thread, with the result that workflow runs never nest.